Fifteen minutes and one use are the limits on a Claude Tag pairing code. An admin who gets a code from `@Claude connect` in Slack, steps away for half an hour, and then pastes it will need a replacement, as will anyone reusing a code. Request another with `@Claude connect` and enter it without delay. The console reports this problem as "Claim code is invalid, expired, or already used".